**Troubleshooting Claude projects**

A project in Claude is a workspace with its own chats, instructions and knowledge base of uploaded documents. These are common points of confusion.

**I can't add Google Drive files to the knowledge base.**
Check three conditions. Drive has to be connected first. The project has to be private, because Drive files can be added only in private projects. On Team and Enterprise plans, an Owner also has to enable it beforehand.

**An indicator says my project is RAG-enabled.**
Nothing needs fixing. RAG stands for Retrieval Augmented Generation, and Claude switches to it automatically once project knowledge nears the context window limit. Claude then searches your files and pulls in only the relevant parts, and the project can hold up to 10x more while response quality is maintained. Uploading and chatting work as before, and you do not have to tell Claude which file to look at.

**A teammate can't find the project I shared.**
Sharing works on Team and Enterprise plans, and where the project appears depends on how it was shared through the "Share" button to the right of the project name. People added by name, by email or through a pasted list of addresses receive an email notification and find the project in their "Shared with you" tab. A project shared with "Everyone at [your organization]" is discoverable in the "Organization" tab.

**Older guidance tells me to star a project or pick a style.**
On the current project page, pinning has replaced starring. The "Use style" menu is deprecated, and its job is now done by Skills.